**Q:** I want to back up a Claude Tag Bundle by saving what the API returns for each credential, then replay it later. Is the response a complete copy?

**A:** No. In the Claude Tag API (beta, Claude Enterprise only), a returned credential repeats the fields of the add request, but `auth` comes back without its secret fields. A bearer header's `value`, a basic credential's `username` and `password`, and a Google service account `key` are all omitted, and each is required when adding a credential, so keep them elsewhere.

The response also has fields beyond those in the add request: `type` (always `bundle_credential`), `id` (prefixed `apc_`), `bundle_id`, `read_only` (`true` when the credential is read-only), `last_used_at`, `created_at` and `updated_at`.